Priya manages laptops for a dental group on Claude Enterprise with the HIPAA configuration applied. The group's records policy says a computer may keep a staff member's Cowork tasks for two weeks, and she had planned a calendar reminder to clear old folders by hand.

Claude Desktop can do this cleanup itself for Cowork (local mode), meaning Cowork sessions that run on the member's computer. Priya sets `cleanupPeriodDays` in Claude Code's managed settings to `14`, the number of days her policy allows. The value must be a whole number of 1 or more, so `0` or a fraction won't do.

If she sets no managed value, Claude Desktop falls back to the value in the member's `~/.claude/settings.json`, or to 30 days. A managed value is how she makes the retention period match the policy instead of each member's own file.